When the newest Claude features are missing on an Android device, the installed mobile app may need an update that the user applies by hand. This is a possible explanation and not a certain one, so it is worth checking whether an update is available. The remedy to try is manually updating Claude for Android through the Google Play Store app.